`claude-opus-5-6` (Claude Opus 5.6) can be deployed on Microsoft Foundry only as Hosted on Anthropic, meaning inference runs on Anthropic infrastructure. Four other Opus and Sonnet models share that restriction: `claude-opus-4-7` (Opus 4.7), `claude-opus-4-6` (Opus 4.6), `claude-opus-4-5` (Opus 4.5, deprecated) and `claude-sonnet-4-6` (Sonnet 4.6). Check one more condition before deploying Opus 5.6: it is a Covered Model, so it requires 30-day data retention unless you qualify for zero data retention.